**My bootstrap handler for the Claude for Office add-in decodes the Entra token and reads `preferred_username` to find the user. Quick and simple. Is that safe enough?**

No. JWT validation is the security boundary of the handler, and the claude-for-msft-365-install bootstrap command calls one that skips it and trusts `preferred_username` from an unverified token "an open endpoint with extra steps."

The add-in sends the token when the manifest has `entra_sso=1`. Before trusting it, verify its signature against Microsoft's JWKS (the published signing keys), using a library and not hand-rolled code. Check the `aud` (audience) and `iss` (issuer) claims exactly. Then look the user up by `oid`, the stable object ID, because `preferred_username` can change while `oid` doesn't.